**Q: How do I list my Claude Managed Agents deployments from Terraform?**

Use the `anthropic_beta_deployments` data source in the Anthropic Terraform provider, whose source address is `anthropics/anthropic`. It lists Managed Agents deployments and returns them in `items`, a read-only attributes list. None of its arguments is required, so an empty block is valid:

```hcl
data "anthropic_beta_deployments" "all" {}
```

To narrow or adjust the query, you can set any of seven optional arguments: `agent_id`, `betas`, `created_at_gte`, `created_at_lte`, `include_archived`, `max_items` and `status`. The provider is a public beta, and Anthropic warns that breaking changes may require updates to your configuration.